Does a failed attempt to redeem a credit token add to the bill? If the Claude API rejects the retry that carried the token, the cost of that retry is zero. The rule covers only the rejected retry, so the earlier refusal and any server tools that ran before it are not refunded. It is one of the billing terms of fallback credit, the Claude Platform beta for resending a refused request to another model without paying to cache the conversation twice.